**Q: I figured the clinical-trial-protocol skill archives everything it finds, including whole FDA guidance documents. Does it?**

No. Under its data minimization strategy, the clinical-trial-protocol skill in Anthropic's anthropics/healthcare repository has each step summarize aggressively. It keeps the top results, 5-10 at most, along with key facts and IDs such as NCT numbers (the trial identifiers) and endpoint types. It also keeps a concise rationale of 2-3 sentences. Full FDA guidance text is discarded, and only excerpts and citations remain. The skill likewise discards lower-ranked search results and the raw results of queries to its MCP (Model Context Protocol) server, which are not needed after analysis.